The `fallback_has_prefill_claim` flag tells retry code whether a refused partial answer can be continued. It appears in the refusal's `stop_details` under fallback credit, the Claude Messages API beta `fallback-credit-2026-07-01`. A value of `true` means the application may place the refused `content` at the end of the conversation as one assistant message and send it with the token. The fallback model resumes from that point, and server tools that have already run aren't executed again.